# Comparing the Six Video Events of the Zoom Video SDK for Web

The Zoom Video SDK for Web reports video changes through six events, which are documented in the events reference of the partner-built Zoom plugin in Anthropic's knowledge-work-plugins repository. They differ in trigger and in payload, the data passed to the handler.

| Event | Fires when | Payload fields |
|---|---|---|
| `peer-video-state-change` | A remote participant starts or stops video | `action` (`'Start'` or `'Stop'`), `userId` |
| `video-capturing-change` | Local video capture state changes | `state` (`'Started'`, `'Stopped'` or `'Failed'`) |
| `video-active-change` | Video becomes active or inactive | `state` (`VideoActiveState`), `userId` |
| `video-dimension-change` | Received video dimensions change | `width`, `height`, `type: 'received'` |
| `video-detailed-data-change` | Video quality details change | `userId`; optional `width`, `height`, `fps`, `quality` (`VideoQuality`) |
| `video-spotlight-change` | The spotlight list changes | `spotlightList`, an array of objects that each hold a `userId` |

The first two rows split along a remote and local line. Remote participants are covered by `peer-video-state-change`, which the plugin's reference marks as critical because it is the event to use for rendering or removing remote videos. Local capture is covered by `video-capturing-change`. Their vocabularies differ too: the remote event has an `action` of `'Start'` or `'Stop'`, while the local event has a `state` written in the past tense and adds `'Failed'`.

Two events mention width and height. In `video-dimension-change` both numbers are regular fields, and the payload has no `userId`. In `video-detailed-data-change` the `userId` is the only field that is not optional, and size, `fps` and `quality` may each be absent.

Only the spotlight event wraps its data in a list:

```typescript
client.on('video-spotlight-change', (payload: {
  spotlightList: { userId: number }[];
}) => {});
```